**Upgrading a schema or server tool version mid-session**

When a tool's input schema has to change during a Claude conversation, or a server tool should move to a newer version, editing `tools` would invalidate the prompt cache. Append a system message instead, holding the updated definition with the tool's name unchanged. The update takes over at that point and applies to what follows. Reusing the name for another type of tool is rejected with a 400 error, though a newer version of the same tool is allowed. The update travels as a `tool_definition` in a `tool_addition` block, part of the Messages API beta `inline-tools-2026-09-15` on models such as `claude-opus-5-6`.